**Q: Agent reads big files and hits APIs all session. Tokens keep climbing. Which Claude API feature?**

Use `clear_tool_uses`. The Claude Cookbook on context engineering (published March 20, 2026) presents it as the way to cap in-session token growth when an agent's context is dominated by large, re-fetchable tool results, with file reads and API responses as the examples. It performs tool-result clearing, part of context editing in Anthropic's API: old results are dropped while the record that each call happened stays.

Two conditions define the fit. The results should be re-fetchable, and the goal is growth within a session. Knowledge that must carry over between sessions is the job of the memory tool. Test clearing configurations against your own workload's tool-use pattern.